Removing an attendee from a scheduled callback event in Zoom Contact Center is mapped to the same OAuth scope as deleting queues, one at a time or in a batch, and deleting a queue's interrupt menu configuration. That scope, per the granular scopes reference in the Zoom plugin for Claude, is `contact_center:delete:queue:admin`. Changes to a queue, to its interrupt settings, or the assignment of a menu based interrupt fall under `contact_center:update:queue:admin`.